**We're an established pen testing firm with CREST accreditation but no CVE credits. Does that rule us out of Red Team Access in the Claude Cyber Verification Program?**

It doesn't, because you need just one proof. A cybersecurity or penetration testing firm applying for Red Team Access in the Cyber Verification Program (CVP) shows one of these:

- a CVE Numbering Authority listing
- full membership in the Forum of Incident Response and Security Teams (FIRST)
- a recent CVE credit
- a testing accreditation such as CREST, CHECK, or FedRAMP 3PAO

The proof must be in your firm's own name, so check the name on your CREST accreditation. You still attest to the tier's security controls, and fitting this category doesn't guarantee approval.